**AWS SigV4 and static `headers:`**

AWS SigV4 is the request signing that a Claude apps gateway upstream for Amazon Bedrock or Claude Platform on AWS may use. When the upstream signs this way, the fixed headers from its `headers:` map in `gateway.yaml` are included in the signature. Your proxy must forward them exactly as the gateway sent them. The `headers:` option itself requires Claude Code v2.1.277 or later on every gateway replica.